**Q: Say one of my worker calls comes back blank halfway through a run of the Claude Cookbook's orchestrator-workers code. Do I lose everything?**

You don't. In the Python `FlexibleOrchestrator` class, each worker (an LLM call handling one subtask) has its output checked, and an empty or whitespace-only result is swapped for a placeholder:

```python
if not worker_content or not worker_content.strip():
    print(f"⚠️ Warning: Worker '{task_info['type']}' returned no content")
    worker_content = f"[Error: Worker '{task_info['type']}' failed to generate content]"
```

The loop then carries on with the remaining subtasks. The failed worker still gets an entry in the results, with the text `[Error: Worker '<type>' failed to generate content]` as its `result`. If later code consumes those results, look for that placeholder, because this check prints a warning and does not raise an exception.